**We named our internal marketplace `org`. The validator says it's reserved. Would `ORG` or `Org` get around that?**

Changing the case won't help. Claude Desktop's managed marketplace sync rejects three marketplace names, `org`, `org-provisioned`, and `unknown`, in any casing. When your Claude Code plugin marketplace uses one of them, `claude plugin validate` prints this warning:

```text
Marketplace name "<name>" is reserved in Claude Desktop
```

The fix is to rename the marketplace to something outside that list. Keep the new name acceptable to Claude Desktop as well: up to 128 characters of letters, digits, `.`, `_`, and `-`, beginning with a letter or digit.